A data engineer, Felix, likes to keep his assistant's shell commands fenced off from the rest of his machine. After finishing a pipeline change for a GitLab repository, he found that nothing had reached the server.

Felix had run `/ship` in Claude Code with the sandbox turned on. `/ship` opens a merge request or pull request, and Claude then keeps working on it from the session, which is called a watch. On GitLab, Bitbucket, or Azure DevOps, these two messages point at the sandbox:

```
Nothing pushed: the sandbox is on
Claude Code's sandbox is on, and
```

Each means that the sandbox blocks the code host or the watch. Felix has two ways forward. He can take the step that the message gives, or he can push the branch himself. If he named a base branch, he includes it when he retypes the command, as in `/ship origin/develop`.